**A teammate has a memory store in a different workspace. Can I just use its ID with my Managed Agents session?**

No. A memory store attached to a Managed Agents session must belong to the caller's organization and also to the caller's workspace, so being in the same organization is not enough when the workspace differs.

The store is identified by `memory_store_id`, which starts with `memstore_` and matches the pattern `^memstore_[a-zA-Z0-9_]+$`. In the session object returned by the beta Create Session endpoint (`POST /v1/sessions`), an attached store shows up in the `resources` array as an entry with `type: "memory_store"` and that ID. To give your session a memory store, pick one from the workspace you are calling from.